**Q: In the oncall-kit web shop example, which card-decline patterns point to something outside the shop, and what should the on-call do about them?**

The correlation table in the fictional card-declines triage reference in anthropics/oncall-kit has two such rows.

If one processor's declines have spiked and its status feed shows degradation, that usually means an upstream outage. The response is to propose failover per the runbook and route to @payments-core.

If declines are up for only one card network and issuer-decline codes dominate, that usually means an issuer-side event, "not ours". The response is comms to support, with no code action.

The example marks the first pattern as seen five times and the second as seen three times; those counts and the team handle are sample data.